**Earlier usage in reports with chat and session tags**

Usage and Cost Analytics API reports with chat and session tags, in beta for eligible Claude Enterprise organizations, keep earlier usage under the tag value that it already has. The value holds if someone later changes the tag, and it holds if the chat or session is moved into or out of a claude.ai project. There is one exception to plan for: some older usage doesn't follow this rule after a move.